A file that Claude creates in the code execution sandbox reaches your application only if it sits in one particular place when the Bash command ends. Files saved elsewhere, such as under `/tmp`, stay inside the container and produce no file ID. The captured ones are listed as `file_id` entries in the Bash result's `content` list. The place in question is the top level of `$OUTPUT_DIR`, a directory that the Claude API's code execution tool creates fresh and empty for each `bash_code_execution` call.